**`default` mode persists after switching the model back**

`default` is the permission mode a Claude Agent SDK session falls into when it is in auto mode (`auto`, with classifier review) and gets switched to a model auto mode doesn't support, on Claude Code v2.1.299 or later. Returning to a supported model leaves the session in `default`. Auto mode resumes only when the application, with the supported model active, makes one of these calls:

```python
set_permission_mode("auto")
```

```typescript
setPermissionMode("auto")
```